A solar panel installer invited a batch of sales reps to Claude Enterprise on the day offers went out. Several took jobs elsewhere and never opened the email. Now the developer of the company's hiring pipeline wonders whether those unanswered messages are costing it room for new people.

That depends on the plan. With a finite seat pool, an invite in the `pending` state holds a seat even though nobody has joined. The seat comes back in either of two ways: the invite is withdrawn, or it is left to expire. On a plan without a seat pool, invites consume nothing.

To free seats without waiting, the pipeline can use the Admin API: list the invites (`read:members` scope), pick the `pending` ones sent to people who declined, and withdraw them (`write:members` scope). Looking those people up as members by email finds no one, because they never joined.